**Q: I'm about to run the setup interview for Anthropic's regulatory-legal plugin. I'm assuming I can revise my answers afterward if I get something wrong. Is that right?**

Yes, that's right. Every answer you give during `/regulatory-legal:cold-start-interview` can be changed later.

The interview, from the claude-for-legal repository on GitHub, sets out to learn three things: which regulators you actually watch, what "material" means to you, and where your policies live. It writes what it learns into a plain-text file, and the plugin reads from that file every time. According to the skill, once setup is done the plugin's commands work the way you work instead of following a generic template.